**Q: Same computer use request works on Bedrock with Claude Sonnet 5.5 but gets rejected on the Claude API. Which tool version do these models take where?**

If the request uses `computer_20251124`, that result is expected. The rules depend on model and platform:

- **Claude Opus 5.5** accepts only `computer_toolset_20260801` on the Claude API and Google Cloud, and still accepts `computer_20251124` on Amazon Bedrock.
- **Claude Sonnet 5.5** behaves the same way, and also rejects `computer_20250124` everywhere.
- **Claude Fable 5.2 and Claude Mythos 5.2** reject `computer_20251124` everywhere except Amazon Bedrock and reject `computer_20250124` everywhere. They take the toolset wherever computer use is offered.

For your Claude API call, change to `computer_toolset_20260801`, which is generally available with no beta header.